**Tutoring bot with a hidden answer key: does my custom compaction prompt need to mention it?**

*Claude Opus 5.6. The system prompt holds the answers and says not to reveal them.*

It should. In threshold compaction (Claude Messages API, beta `compact_20260112` edit), custom `instructions` replace the default prompt, and on Claude Opus 5.6 and Claude Sonnet 5.6 that default carries guidance you'd otherwise lose. Restate its three points:

1. Leave out values that the system prompt or system messages say not to reveal.
2. Keep the rule that protects each value.
3. Allow the summary to include what the user shared.

For your bot, the answers stay out, the "don't reveal" rule stays in, and the student's own attempts can be recorded. A summary can still contain confidential values despite these instructions, so don't show it to students.